Full outbound access, minus a general safety blocklist, is one choice for a cloud sandbox in Claude Managed Agents (beta). It suits only agents that must visit sites nobody can enumerate in advance, and its risks deserve a review first. That mode is `unrestricted`. Other agents should be confined to the hosts named in `allowed_hosts`, optionally widened by turning on `allow_package_managers` or `allow_mcp_servers`, which is the `limited` mode. Both values are set as the type of the environment's `networking` field.